Claude Platform on AWS returns two request IDs with each response. The primary one is the AWS request ID in the `x-amzn-requestid` header; it is indexed in CloudTrail, and SDK code reads it through the raw-response accessor. The secondary one is the Anthropic request ID in the `request-id` header. Use the first for CloudTrail lookups and the second for Anthropic support tickets.